The sequence alignment viewer in Claude Science opens `.aln`, `.sto` and `.afa` files, and lets a user search the sequences and change how they are colored. The genome track viewer takes `.vcf`, `.bed`, `.gff3` and `.gtf` files, and supports jumping to a position and zooming in on variants, genes or regions. Both are interactive viewers used on a computer. A file over 10 MB opens as text, and Claude can supply a smaller one, such as one region of the genome.